**Settings a skipped Claude Code admin source can still supply**

Even when Claude Code selects just one managed source under the default `"first-wins"`, a lower-ranked MDM policy or managed settings file isn't wholly silent. The sandbox locks, `forceRemoteSettingsRefresh` and the per-variable merge of `env` are among the things gathered from remote settings, MDM or OS-level policy, and managed settings files alike. Switching `managedSourcesBehavior` to `"merge"` keeps that true, and the user-writable HKCU registry is left out in both modes. These are known as cross-source keys.